Every quarter the volunteers at Deshawn's food bank rotate coordinator duties. He wants his small Zoom Team Chat script to give the incoming coordinators more control over the group's common area and return the outgoing ones to ordinary status.

In the Zoom Team Chat API, that area is a shared space, and its administrators are managed on one path. The Team Chat reference in the partner-built Zoom plugin for Claude lists two operations there:

```
POST   /chat/spaces/{spaceId}/admins
DELETE /chat/spaces/{spaceId}/admins
```

`POST` promotes shared space members to administrators, with operation ID `promoteSpaceMembers`. `DELETE` demotes shared space administrators to members, with operation ID `demoteSpaceAdmins`. Deshawn uses `POST` for the incoming coordinators and `DELETE` for the outgoing ones. Removing someone from the space is a different operation, `deleteSpaceMembers`, on the `/members` path.